`agent-memory-2026-07-22` is the `anthropic-beta` header value that the Claude Managed Agents docs' examples now send on `/v1/memory_stores` calls, according to the CMA API reference in the launch-your-agent skill. It goes in place of `managed-agents-2026-04-01`, and sending both values on one call returns a 400. The SDKs and the `ant` CLI set it automatically. Attaching a memory store is a session call, so that request keeps `managed-agents-2026-04-01`.

```
anthropic-beta: agent-memory-2026-07-22
```